The reference custom tool loop, the async Python client for Claude Managed Agents, opens by reading the session's history, and it ends at once if the last turn there is over. Launching it ahead of the `user.message` event is therefore a pitfall. The correct order is to send the `user.message` first and start the loop second. The simple streaming loop for custom tools uses the reverse order, opening its stream before the message is sent.